A session that you began from the terminal can be opened in a browser once the self-hosted Claude Managed Agents Compose stack runs with the mock sign-in provider, which is for throwaway data only. The path is short: click **Continue with SSO**, sign in as the demo administrator **alice**, open **Sessions** from the sidebar, and choose the session. It starts at the console's address, `http://127.0.0.1:8400/`, loaded on the machine that runs the stack.